Every photo in a wildlife archive needs a tidy caption made from a ranger's field notes, and the backlog is huge. The Java developer wants to hand Claude the whole pile together. She already has `import com.anthropic.models.messages.*;` at the top of the file, yet `BatchCreateParams` will not resolve.

The Batch API is the part of the Claude API for submitting requests as a group, and the Java SDK keeps its classes in a separate subpackage, `com.anthropic.models.messages.batches`. A Java wildcard import does not reach into subpackages, so these classes need imports of their own:

```java
import com.anthropic.models.messages.batches.BatchCreateParams;
import com.anthropic.models.messages.batches.BatchResultsParams;
import com.anthropic.models.messages.batches.MessageBatch;
import com.anthropic.models.messages.batches.MessageBatchIndividualResponse;
```

General non-beta types such as `Message` and `Model` stay one level up, in `com.anthropic.models.messages`.